**Q: We have one rule that can never be skipped. I assumed writing it in CLAUDE.md guarantees that Claude Code obeys it. Or would a skill be stronger?**

Neither is the right home for that rule. Put it in a hook. `CLAUDE.md` and skills are both instructions that Claude follows, whereas a hook is code that actually runs. When skipping a rule isn't acceptable, it shouldn't depend on instruction-following at all.

The other two places still have their jobs. `CLAUDE.md` holds conventions that always apply, such as naming rules, and skills hold procedures and reference material for a particular kind of task. A rule that Claude must not be able to skip is the case that calls for a hook.